**Logged in to Claude in Excel, but Word asks again**

Kenji, an accountant on a Mac, signed in to Claude in Excel this morning. Opening Word an hour later, he meets the login screen again and suspects the first attempt failed.

His Excel sign-in is fine. With Claude for M365, any Office app or Office account that has storage of its own requires its own sign-in. On macOS every Office app has separate storage, so Kenji signs in once in Excel, once in Word, and likewise in PowerPoint or Outlook if he uses the add-in there.

On Windows the store is divided by signed-in Office account, so a second Office account needs its own sign-in, and two Office apps can also have separate storage. An app with its own storage keeps its sign-in until the user signs out in that app.